To keep Claude off the desktop while it still browses the web, a user of the computer-use-best-practices demo (anthropics/claude-quickstarts) can drop the pyautogui screen-control tools, which are `computer`, `computer_batch` and `open_application`. The headless Playwright tools, `browser` and `browser_batch`, then remain. Removing both groups is not allowed, since one must stay active. Screen control is governed by `enable_computer_use_tools` and the Playwright pair by `enable_browser_use_tools`, and each is `true` unless overridden.

```bash
CU_ENABLE_COMPUTER_USE_TOOLS=false python -m computer_use \
  "Navigate to https://en.wikipedia.org/wiki/Special:Random three times, \
   take a screenshot each time, then summarize what you saw."
```